Two teammates, one on a MacBook and one on WSL2, ran the same test of Claude Code's limits on shell commands and got different errors. They wonder whose setup is broken.

Both results can be correct. The test for Bash sandboxing, which limits where Claude's commands write and connect, uses two commands run in the Manual permission mode from a sandboxed project outside the home folder, declining any unsandboxed rerun:

```bash
touch ~/sandbox-probe
curl --noproxy '*' https://example.com
```

In a working sandbox, the `touch` command fails with `Operation not permitted` on macOS and with `Read-only file system` on Linux and WSL2. The `curl` command fails with `Could not resolve host`. Claude is the one that receives the error text, so each teammate asks Claude what each error says and compares it with these messages.